Applying tags, glossary terms, owners and descriptions at scale is a job that AI agents can carry out through a Claude marketplace plugin. Tools for editing metadata in this plugin include `add_tags`, `add_terms`, `add_owners`, `add_related_terms`, `add_structured_properties` and `remove_domains`. All of them belong to the MCP server from DataHub, which is the product that the plugin is named after.